**Why does my Claude Haiku 5.5 research agent quit early and skip searches? It has a long prompt and runs at `low` effort.**

The effort level is the likely cause. In long agent prompts, Claude Haiku 5.5 at `low` is more likely to skip a search, stop early, or skip a check. That level is the cheapest and fastest, and it suits chat, short tool tasks, and simple high-volume requests.

For knowledge work, longer agent tasks, and strict instruction following, set `output_config.effort` to `high`:

```json
{"output_config": {"effort": "high"}}
```

Move to `xhigh` or `max` only where your evals show a quality gain. At those two levels, also compare performance, cost, and speed against Claude Sonnet 5.6.